**After a Claude Desktop update on Windows, our endpoint agent started blocking `claude-ssh-broker.exe`. Can I just add its new hash?**

Avoid that: both the file hash and the path change with every update, so don't match on either. SSH remote sessions in Claude Desktop on Windows rely on three additional helper programs in the installed app's `resources` folder: `claude-ssh-askpass.exe`, `claude-ssh-broker.exe`, and `claude-ssh-proxy.exe`. Set your security software to trust the publisher `Anthropic, PBC`. If the tool matches certificates instead, export the certificate from the programs' signatures and verify its SHA-1 thumbprint against Anthropic's listed ones, `60C2D9C51F09822FFF4F194DE9EEDB67451292D1` (issued October 2026) and `0D7581D2C51C59DF686C3000C70BF543F9F6C6CB` (issued October 2025).